**Q: I turned on prompt caching for my tool definitions so they'd stop eating my context window, but my Claude API agent still fills up just as fast. Did I misconfigure it?**

Probably not, because freeing context isn't what prompt caching does. Caching lets later requests reuse a stored prefix, and it lowers the price you pay for those tokens on subsequent requests. The token count in the context window stays exactly the same, so cached tool definitions occupy as much space as uncached ones.

To reclaim space, use a feature aimed at that. Tool search keeps definitions out of context until Claude asks for them. Context editing removes old `tool_result` blocks from the history. Programmatic tool calling keeps intermediate results out of the history altogether.